**Q: I lead an MCP working group and have a contributor who can't even open pull requests yet. Is anyone working on letting leads bring people in themselves?**

Yes. One of the initial deliverables of the Model Context Protocol (MCP) Infrastructure Working Group is letting authorized leads of MCP working groups invite contributors to the organization and manage access for their own groups. The group's scope explicitly covers contributors who cannot yet open pull requests.

Two limits apply. The capability is meant for authorized leads, and the access they manage is for their own groups. The Infrastructure Working Group does not decide who holds a role or change approval requirements; project governance defines who can do what. This is listed as an active work item, so it describes a deliverable rather than a finished tool.